**JSON-only prompts and Claude citations**

A JSON-only prompt is a user or system prompt such as "Return only a JSON object, no other text." It should be avoided in Claude API requests that have citations enabled on their documents. The request does succeed. However, on models that support citations, `claude-opus-5-6` among them, the response might contain few or no citations. Asking for one "field: value" line per field and parsing the lines in code is the recommended way to obtain cited structured data.